**`domain_read_only` at a glance**

`domain_read_only` is a domain error of the Claude Tag API, which is in beta and open only to Claude Enterprise organizations. It refuses an update or a delete whose target is a read-only domain entry of a Bundle. Domain entries allow or block hosts, and error messages call them Bundle Domains. The status is `400`, and the message is:

```text
the Bundle Domain is read-only
```

Edit or remove the entry in claude.ai, or ask your Anthropic account team when it isn't listed there.